**Delivering a Vault secret ID to a Helm-installed server**

With the `approle` login to HashiCorp Vault, a self-hosted Claude Managed Agents server reads its secret ID from a file, so a Helm install needs that file inside the pod. Store the secret ID in a Secret in the server's namespace. Each key becomes a file in `/run/cma-server/extension-files/`, which means a key called `secret-id` appears at `/run/cma-server/extension-files/secret-id`. Put that path in `approle.secret_id_file`. The server Helm chart learns which Secret to mount from its `server.extensionFiles.secretName` value.